`allowManagedHooksOnly` is a Claude Code setting whose interaction with plugin hooks was improved in version 2.1.101. When it is set, hooks that come from plugins force-enabled by managed settings now run. The change applies under that condition: the plugin supplying the hooks must be one that managed settings force-enable.